**I've run my Etsy shop for years and honestly can't tell which listings have thin or tired images. Can Claude tell me where to start?**

The Bulk Photo & Video Upload for Etsy plugin in the Claude marketplace has a skill for this, named `find-photo-gaps`. Its listing says the skill looks for four problems across Etsy listings: few photos, no video, no alt text (a written description of an image) and a weak main photo. It then lists what to add first, which gives you an order to work in.

The skill is meant for moments when a seller asks which listings need better photos or wants a photo audit.